`Killed`, printed during a Claude Code install on Linux, is fixed by freeing memory or adding swap space. The similar-looking `Installation was killed before it could finish` has no single remedy, because the cause to fix depends on the exit code. A third install message, `Raw mode is not supported`, is handled by rerunning the installer.